**Q: I wanted a live progress bar for my Claude batch, but the counts show everything as `processing` even after a long wait. Is it stuck?**

That pattern alone doesn't mean it is stuck. The `request_counts` field of a Message Batch tallies the batch's requests by status: `processing`, `succeeded`, `errored`, `canceled` and `expired`. Every request starts as `processing` and moves to another status only once processing of the entire batch ends, so the numbers won't tick upward one request at a time and can't drive a progress bar. What always holds is the total: the values sum to the number of requests in the batch. Batches in the Message Batches API can take up to 24 hours to complete.